# Design note: getting a token into a plugin listed in the Claude plugin directory

A plugin that talks to an authenticated service needs the user's credential. Three designs come to mind, and validation in the developer portal treats each differently.

**Writing the value into a file.** Validation blocks this wherever the real credential sits, and documentation and example files get no exemption. A credential placed in an MCP server's headers is reported as **Secret in MCP headers**.

**Borrowing it from the user's environment.** A plugin could read a variable that is already set, such as `$GITHUB_TOKEN`, and send it to a server. The directory holds that for a reviewer with **Uses a credential from the user’s machine**, even when the pattern appears only in a README example. An HTTP hook that sends such a credential is blocked outright.

Moving the variable into a helper script doesn't avoid review. A script run by a hook or an MCP server is held as **Scripts the validator couldn’t follow** when it contains any shell variable besides `${CLAUDE_PLUGIN_ROOT}`, which Claude Code sets to the plugin's installation directory. Command substitutions, calls to other files in the plugin, package installs and package launchers (commands such as `npx` that download a package and run it) cause the same hold.

**Asking the user.** This is the design the directory expects. Add one `userConfig` entry to `plugin.json`, the plugin's manifest, for each secret, set `sensitive: true` on it, and refer to the value as `${user_config.KEY}`, with the entry's own key in place of `KEY`.